Opening a door, and not pitching, is the aim of a first LinkedIn message to a prospect. Such a message carries neither attachments nor links. These constraints sit alongside a 300-character maximum in the LinkedIn part of the outreach formats guide, a reference file of the compose-outreach skill. That skill is included in the Common Room plugin, a partner-built plugin published in the anthropics/knowledge-work-plugins repository on GitHub.